**Q: Using the confirm dialog template from `build-mcp-app`. Can I change the confirm button text, and what gets sent on click?**

You can, through the tool's result. The confirm dialog template in the `build-mcp-app` skill (`mcp-server-dev` plugin, anthropics/claude-plugins-official) expects text content of `JSON.stringify({ message, confirmLabel? })`. The widget displays `message` above two buttons, Cancel and Confirm, and when `confirmLabel` is present it overrides the confirm button's text:

```js
app.ontoolresult = ({ content }) => {
  const { message, confirmLabel } = JSON.parse(content[0].text);
  document.getElementById("msg").textContent = message;
  if (confirmLabel) document.getElementById("confirm").textContent = confirmLabel;
};
```

Clicking sends a user message through `app.sendMessage`: "Confirmed." from the confirm button and "Cancelled." from the cancel button. In the template those two strings are fixed, so a custom label doesn't change them.